Drawing a diagram for a design review, a software architect reaches the arrow that carries a user's question to the model. Her company plans to host Claude on site, and she has to show whether that question and its answer ever leave the building.

With Claude via AWS AI Factories, they stay on premises, meaning in the customer's own data center. An AWS AI Factory is a dedicated deployment that AWS builds and operates at the customer's site. Claude is served through Amazon Bedrock inside that AI Factory. Inference, the step in which the model processes a prompt and produces a response, runs entirely on AI infrastructure in the customer's data center. For that reason the inputs (prompts) and the outputs remain in the customer's own environment, and her arrow can begin and end inside it.